Repeated prompts whenever Claude saves files to a design or deck during a task are expected in Claude Desktop on third-party (3P) 20.24353.0 or newer, and they continue until the user picks **Allow for this task**. Since 19.56994.0, creation and the task's first save of each item need approval, while small edits after that save don't. Certain changes, like image or font uploads, also prompt, as does a file added straight from a user's folder when **Allow for this task** doesn't cover it. This behavior belongs to **Manual** mode.